**ID prefixes in a Create Plugin response**

In the example response for the Plugins API's Create Plugin endpoint (`POST /v1/organizations/plugins`), each ID field has its own prefix. `id` begins with `plugin_`, `latest_version_id` and `served_version_id` begin with `pluginver_`, `marketplace_id` begins with `marketplace_`, and the creator's `user_id` begins with `user_`.

```json
{
  "id": "plugin_01JyHfbRkZvD1gW7oTqXc3Ne",
  "latest_version_id": "pluginver_01KaZmQpRsTuVwXyZ2b4c6d8",
  "marketplace_id": "marketplace_01HxQ3v9KpZ2mTn8RwLc4Ys7",
  "served_version_id": "pluginver_01K9wPcHd4Rm2Tx8Vq6Ln3Sb"
}
```

The excerpt shows four of the object's fields. The Plugins API is limited to Claude Enterprise organizations and excludes Claude Platform (Claude Console) organizations and those with HIPAA readiness enabled.